**Exercise: predict what the tool runner does next**

The tool runner is a beta helper in Anthropic's SDKs that sends requests to Claude, runs the requested tools, and by default appends the assistant message and tool results to its history. For each situation, decide whether the current turn stays in the history and what happens afterward.

1. Go SDK: after `NextMessage(ctx)` returns a message with tool calls, the code sets `runner.Params.MaxTokens = 2048`.
2. Java SDK: inside the `for` loop, the code builds new parameters from `runner.params()` and passes them to `runner.setNextParams()`.
3. Ruby SDK: the code calls `next_message`, then `feed_messages`, then `next_message` again.
4. Ruby SDK: the code calls `feed_messages` within an `each_streaming` block.
5. C# SDK: the code calls `SetParams()` on a turn whose stop reason is `max_tokens`.

**Answers**

1. The turn stays. Go differs from the other SDKs in appending unconditionally, and editing the public `Params` field cannot stop it. The new limit takes effect on the following API request.
2. The turn is dropped. `setNextParams()` cancels the automatic append, the message that was just yielded is discarded, and the replacement parameters go out exactly as given.
3. The turn stays. Its assistant message and tool result were already in the history when `next_message` returned, and feeding a follow-up between steps is not a takeover. Using `runner.params.update(...)` there would adjust request parameters in place.
4. This is a takeover of message history. The same holds for an `each_message` block, and for reassigning `runner.params[:messages]` in either kind of block.
5. The loop exits. The C# runner stops on every stop reason except `tool_use`, `pause_turn`, and `compaction`, even with changed state. State changes belong on `tool_use` turns only.